**Q: I need to scope the work before we upgrade. What actually breaks between 0.x and v1 of the Anthropic Python SDK?**

The breaking changes in v1 fall into these areas:

- The HTTP layer is built on `httpx2` instead of `httpx`.
- `.with_raw_response` returns the new response classes.
- The legacy Text Completions API is removed.
- Deprecated request parameters are removed.
- Deprecated type aliases and exports are removed.
- Deprecated helper arguments and behaviour are removed.
- Header names are matched case-insensitively.
- Header values given as bytes no longer work.
- On Bedrock, a region is now required.
- On Bedrock, unknown streaming events are skipped.

The minimum Python version also rose from 3.9 to 3.10. Running `pyright` or `mypy` after upgrading flags almost all of these as errors.